**Briefing: what a people-report output contains and where its data comes from**

*What it is.* People-report is a skill in the human-resources plugin of Anthropic's knowledge-work-plugins GitHub repository. From HR data it produces headcount, attrition, diversity, or org health reports, analyzing the workforce to surface trends, risks, and opportunities.

*Report layout.* The skill's Markdown template opens with a heading that gives the report type and date. Five sections follow. The Executive Summary holds 2-3 key takeaways. Key Metrics is a table with columns for metric, value, and trend, the trend being up, down, or flat. Detailed Analysis contains charts, tables, and narrative for the specific report type. Recommendations lists data-driven recommendations and action items. Methodology closes the report by stating how the numbers were calculated and noting any caveats.

*Engagement and productivity measures.* Beyond retention and diversity, the skill names metrics in two further areas. For engagement, these are survey scores and trends, eNPS (Employee Net Promoter Score), participation rates, and themes in open-ended feedback. For productivity, they are revenue per employee, span of control efficiency, and time to productivity for new hires.

*Connectors.* Two optional connections change the workflow. A connected HRIS (human resources information system) lets the report be generated with no CSV upload, because the skill tells Claude to pull live headcount, tenure, department, and level data. If a chat tool is connected, Claude is told to offer to share the report summary in a relevant channel.